**How can I tell my cron expression was understood correctly?**

*I always get cron wrong. After creating a Claude Managed Agents scheduled deployment, must I wait for the first run to find out?*

No waiting is needed. The create call in this beta API returns a deployment object, with an ID prefixed `depl_`, and its `schedule.upcoming_runs_at` lists the next fire times:

```json
{
  "id": "depl_01xyz",
  "status": "active",
  "paused_reason": null,
  "schedule": {
    "type": "cron",
    "expression": "0 20 * * 5",
    "timezone": "America/New_York",
    "last_run_at": null,
    "upcoming_runs_at": ["2026-05-09T00:00:00Z", "2026-05-16T00:00:00Z", "2026-05-23T00:00:00Z"]
  }
}
```

Compare those timestamps with what you intended. The object also carries `status` and `paused_reason` at the top level, while `last_run_at` sits inside `schedule`.